Amara, a data analyst, wrote a shell alias just to attach her personal helpers folder at each launch, so that its skills and subagents appear in her reporting project. She would prefer to record the folder once.

Claude Code v2.1.349 or later allows that. Skills, commands and subagents can load from a directory listed under `permissions.additionalDirectories` in the project's `.claude/settings.local.json`, provided the directory lies outside her other working directories:

```json
{
  "permissions": {
    "additionalDirectories": ["/home/amara/helpers"]
  }
}
```

The listed directory and the project both have to be trusted afterward. Two situations rule this route out: the project is not in a Git repository, or Git has tracked `.claude/settings.local.json` at any point. In either case Amara has to keep passing the directory with the `--add-dir` flag.